**Q: Shape of a tool definition for Claude Managed Agents when my own code does the work?**

That's a custom tool. In Python it's a dict with four keys: `"type": "custom"`, a `name`, a `description` that tells the agent what the tool does, and an `input_schema` written in JSON Schema. This example comes from the Claude Cookbook's MongoDB Atlas fraud review agent:

```python
{
    "type": "custom",
    "name": "get_transaction",
    "description": "Fetch the full transaction record under review.",
    "input_schema": {
        "type": "object",
        "properties": {"transaction_id": {"type": "string"}},
        "required": ["transaction_id"],
    },
}
```

The definition holds no implementation. When the agent calls the tool, the session pauses and your host process runs the matching handler and returns a JSON result.